When a build finishes and a Model Context Protocol (MCP) server reports that as an event, Claude can act on it, provided Claude Code is subscribed to that server's events. A finished build is one example of an event, and Claude Code can subscribe to events from MCP servers that offer them. This capability is the MCP events beta in Claude Code, announced on December 15, 2026.